Curative, the health insurer that built provider-contracting agents on Claude, had raised a $150M Series B at a valuation of $1.275B, according to Anthropic's November 10, 2026 article "How Curative is building a national provider network with agents on Claude." The same article gave the size of its customer base as of December 2025: 165,000+ members and 1,200+ employers. Employers are the buyers of Curative's health plan.